To cover time continuously when polling the Compliance API Activity Feed on Claude Platform, start every window exactly where the last one stopped, and end it 1 minute or more before the present so its contents have become queryable. The end is expressed with `created_at.lt`, and that same timestamp becomes the following window's `created_at.gte`. One such window covers 07:00 up to 08:00 UTC:

```bash
--data-urlencode "created_at.gte=2026-04-20T07:00:00Z" \
--data-urlencode "created_at.lt=2026-04-20T08:00:00Z"
```